**Q: Claude gave me a TRES Finance link containing `amountBetween=50000,` with a comma and nothing after it. I'm guessing that's deliberate and means no upper limit?**

That guess is correct. The tres-ledger-link skill in the TRES Finance plugin for Claude Code gives `amountBetween` the format `<min>,<max>` and requires exactly one comma, even when one side is open. So `100,500` is a range, `100,` means 100 or more, and `,500` means 500 or less.

The skill's own example for USD-only transfers of 50k or more leaves the maximum empty and pairs the range with `amountAsset`:

```
https://<subdomain>.tres.finance/ledger?assetClasses=FIAT&amountBetween=50000,&amountAsset=USD
```